Microsoft Foundry belongs to a group of four platforms with identical OpenTelemetry support for Claude. The other three are Claude Models on Google Cloud (Google managed), Amazon Bedrock and Amazon Bedrock (bedrock-runtime). OpenTelemetry is a vendor-neutral tracing standard, and on each of these platforms its status for the Messages API is Available on all models. None of the four lists another API. Managed Agents tracing appears instead on the Claude API, Claude Platform on AWS and Claude Models on Google Cloud (Anthropic managed).